**I'm updating a skill that already exists. I assume the skill-creator guide lets me jump past the "concrete examples" step, since that's for new skills?**

An existing skill isn't the condition for skipping it. The skill-creator guide, a reference file in the plugin-dev plugin of anthropics/claude-plugins-official, says Step 1 remains valuable even when working with an existing skill. It should be skipped only when the skill's usage patterns are already clearly understood.

The purpose of Step 1 is to clearly understand concrete examples of how the skill will be used. Those examples can come from either of two places: the user supplies them directly, or they are generated and then validated with the user's feedback.